A subagent in the Claude Agent SDK, meaning a separate agent instance spawned by the main agent, can have its own tailored system prompt with specific expertise, best practices and constraints. A `database-migration` subagent is an example. Its prompt can hold detailed knowledge of SQL best practices, rollback strategies and data integrity checks, material that would be unnecessary noise in the main agent's instructions.